Yuki has added repository-push notices to her MCP server, yet clients never ask for them. She mentioned the feature in her README and assumed that would be enough.

Clients of MCP Events, the Beta extension to the Model Context Protocol (revision `2026-07-28` or later), don't send `events/*` requests to a server that hasn't advertised the extension. Yuki's server has to include the identifier in its `server/discover` capabilities:

```jsonc
{
  "result": {
    // Other fields...
    "capabilities": {
      "extensions": {
        "io.modelcontextprotocol/events": {
          "listChanged": true,
        },
      },
    },
  },
}
```

The `listChanged` flag is conditional. A server sets it if it sends `notifications/events/list_changed`. Yuki's server does send that notification, so she sets the flag to `true`.